**Four places a guest ID can get lost**

Guests at a ski resort message a concierge built on the Anthropic TypeScript SDK. The code labels each request with a guest ID, yet the Claude API's spans show nothing under `user.id`.

That label travels as OpenTelemetry baggage, key-value pairs in the W3C `baggage` header. Work through four checks:

1. The W3C baggage propagator has to be registered with OpenTelemetry. C# is the one language that skips this.
2. TypeScript applications, like this one, also need a registered context manager.
3. The ID can't contain an email address, because the API drops such values. An opaque ID like `"4f2a"` is fine.
4. The API doesn't set `user.id` when the organization has a HIPAA or FERPA data-handling restriction with Anthropic.

For Managed Agents turns, consult the description of the `anthropic.session.turn` span.